**The standard behind signed-token client authentication in MCP**

An automated Model Context Protocol (MCP) client can prove who it is by sending the authorization server a JWT signed with its private key, as an alternative to a client ID and secret. Under the MCP OAuth Client Credentials extension, the token request carries the signed JWT in `client_assertion`, alongside `grant_type=client_credentials`, and the server checks it against the public key registered for that client. This recommended credential format is called JWT Bearer Assertions, and the document that specifies it is RFC 7523.